**My understanding is that Anthropic expected Mythos-level hacking ability to stay rare for a long time, so most old bugs would stay buried. Is that right?**

No, Anthropic forecast the opposite. In "Preparing your security program for AI-accelerated offense," it said that models with capability levels similar to Claude Mythos Preview, its newest frontier model at the time, would be widely available before long. It also put a time frame on the consequence: within the next 24 months, counted from when it wrote, vast numbers of bugs that had sat unnoticed in code, possibly for years, would be found by AI models and chained into working exploits. Both points were Anthropic's predictions, made in light of how fast AI was progressing.